**Q: I'm new to Anthropic Sandbox Runtime (srt). It doesn't use a container, so what actually stops a command from touching files it shouldn't on my Mac or my Linux box?**

The operating system does the enforcing, and srt configures it differently on each platform. On macOS, srt uses `sandbox-exec` with Seatbelt profiles that it generates dynamically; each profile specifies which paths may be read and which may be written. On Linux, srt uses `bubblewrap` and builds the sandbox out of bind mounts, marking each directory read-only or read-write according to your configuration. Either way, the paths you configure become OS-level rules, so a blocked read on macOS looks like this:

```bash
$ srt "cat ~/.ssh/id_rsa"
Running: cat ~/.ssh/id_rsa
cat: /Users/ollie/.ssh/id_rsa: Operation not permitted
```